**Q: My deploy job retries failed HTTP calls automatically. If it sends the Claude API's create-tunnel request twice with the same body, do I just get the same tunnel back?**

No. Create Tunnel (`POST /v1/tunnels`) is not idempotent, meaning that a repeated request does not resolve to the earlier result. Each creation allocates a fresh hostname and provisions a tunnel, so two successful calls leave you with two MCP tunnels on two different hostnames, even when the bodies match.

Be careful with blind retries on this call, and save the `id` and `domain` from the response you intend to keep. The Tunnels API is in research preview, requires `anthropic-beta: mcp-tunnels-2026-06-22`, and may change without a deprecation period.